A software consultancy already has Claude connected to its timesheet tools, with the stack running in the `mcp-tunnel` namespace. A developer adding a second connection is about to rerun the same commands from the same folder.

Reusing the name of an existing MCP tunnel install in Claude Enterprise can replace the running stack. Choose another install name that contains `mcp-tunnel` in any of these cases:

- A tunnel stack already runs in the `mcp-tunnel` namespace.
- With Argo CD, an Application or an earlier install's namespace already has that name, unless you're reusing your files after a compromise.
- You want a different release name.

The first case applies, so she picks `mcp-tunnel-sales` and uses it in every step and command for this install, including as the namespace. She also works in a new directory, so the existing install keeps its files.